**Polling a Managed Agents session for its events**

A Python program can check what has happened in a Claude Managed Agents session by polling, which means requesting the session's events as a list. Each item reports its kind through `type` and its identifier through `id`, and the items are found by iterating the response's `data` attribute. The beta SDK call that returns this response is `client.beta.sessions.events.list`.

```python
events = client.beta.sessions.events.list(session_id=session.id)
for event in events.data:
    print(event.type, event.id)
```